**`resumption.token` is left out once the turn is over (Python SDK)**

`resumption.token` continues a paused turn in Resumable Messages (Claude API beta). After a stop such as `end_turn` the turn has ended, so the request carrying the next `user` message has no token. Before sending it, add the final `content` to the `assistant` message that holds the turn's earlier blocks. Discard the response instead if it is the rare `schema_enforcement_failed` case. Below, `turn_blocks` lists those earlier blocks, `first_user_message` opened the turn, and `last` is the final response.

```python
messages = [
    first_user_message,
    {"role": "assistant", "content": [*turn_blocks, *last.content]},
    {"role": "user", "content": "Add a glossary."},
]

with client.beta.messages.stream(
    model="claude-opus-5-6",
    max_tokens=32768,
    messages=messages,
    resumption={"type": "enabled"},
    betas=["resumption-2026-10-08"],
) as stream:
    response = stream.get_final_message()
```